The setup of a self-hosted Claude Managed Agents server can stop a risk detection check, as it does when `inference.provider` is `gateway`. You find the specific reason in the server log. What the console displays depends on history. After an earlier check has completed, you see a **Failed** label whose tooltip blames the server's setup. With no completed check before it, the page reads "Last check couldn't start".